ClickHouse Cloud, a fully managed analytical database, includes observability among the uses in its Claude Marketplace listing. According to the listing, the service helps find the cause of slow requests, failed workflows and poor AI responses. It is said to give developers, SREs (site reliability engineers) and their agents the evidence to resolve incidents and improve application behavior. The listing also states that ClickHouse Cloud keeps full-fidelity telemetry affordable to retain and fast to query.